Two tools show up late in a home-renovation estimator. The `book_contractor` tool is written into the codebase but should wait until the customer approves a quote. A supplier's pricing tool is generated only after the customer names a supplier. The developer plans to send both definitions mid-chat.

Claude's Messages API treats them differently, under the beta header `inline-tools-2026-09-15`. Because `book_contractor` is known at the first request, it belongs in `tools` with `defer_loading: true`, which withholds it from the model. A system message later offers it by reference:

```json
{
  "role": "system",
  "content": [
    {
      "type": "tool_addition",
      "tool": { "type": "tool_reference", "name": "book_contractor" }
    }
  ]
}
```

The pricing tool is the case for a `tool_definition`, which carries the full definition by value. That form is meant only for tools unknown at the first request or that change later. At least one tool in `tools` should stay non-deferred.